An administrator who has locked down permission rules in Claude Code has not thereby locked the list of allowed MCP servers, because separate keys control the two. Keeping `allowedMcpServers` limited to what managed settings define is the job of `allowManagedMcpServersOnly`, set to `true` next to that list in a managed settings source. The permission-rules key, which does no enforcement of the MCP allowlist, is `allowManagedPermissionRulesOnly`.